Three fast tests cover a Zoom UI Toolkit session from token to teardown. A developer confirms that a JSON token comes back from the token endpoint, that session events fire after a successful `joinSession`, and that the container is cleaned up with no errors once the session is closed. The UI Toolkit 5-Minute Preflight Runbook, part of the partner-built Zoom plugin in anthropics/knowledge-work-plugins, calls these its quick probes.